**Q: Which marketing numbers does Helena by Enrich Labs report on?**

Its Claude marketplace listing names five: traffic, leads, conversions, CPA and ROAS. CPA stands for cost per acquisition, and ROAS stands for return on ad spend. Helena by Enrich Labs is a plugin that connects Claude to an autonomous AI marketing agent, and analytics is one of the agent's jobs, alongside paid ads, SEO and social media. The listing says that Helena tracks cross-channel performance, meaning performance across marketing channels, and that it reports on those five measures.